`forceHotReloadPrompt` in Claude Code's `sec-default` plugin refuses a mod from a session's dev-mods folder when there is nobody to answer its question: under `claude -p`, before a session is bound, or when the question is rejected or dismissed. The refusal reads:

```
nobody answered the question about it (forceHotReloadPrompt); <plugin> was not loaded
```

Nothing is kept in that case, and a failure of the plugin's hook refuses the mod as well, through its `.catch`. A start's first load can come before a session is bound; the engine then judges the plugin again once one is, and the person is asked.